**A Safari-only layout bug got reported, so I figured my Claude Managed Agents agent could upgrade Playwright and load the page in WebKit. Will that work in a cloud sandbox?**

Not with what the sandbox ships. Cloud sandboxes in Claude Managed Agents (beta) include Playwright, the browser automation library, for both Python and Node.js, but Chromium is the only browser provided for it. WebKit is not installed, and neither is Firefox.

The upgrade would also cause a problem of its own. A different Playwright version looks for a browser build that is not present in the sandbox. Have the agent use the pre-installed Playwright packages, and plan on Chromium for any page it loads.